**Plateau: intervals outrank point estimates**

A plateau in a `/claude-api hillclimb` run is the likely diagnosis when several consecutive rounds leave the score inside the noise. The point estimates for the Claude-powered app may drift upward, but if their intervals overlap, the apparent climb does not count as movement. The next step is to categorize the remaining failures by root cause, for example artifact gap, grader disagreement or harness fault, before spending another round on content changes.